**`web_search` and `web_fetch` have separate domain lists**

`web_search` and `web_fetch`, the web tools in the Claude Managed Agents toolset (beta header `managed-agents-2026-04-01`), each carry a domain list of their own. Their restrictions can therefore differ. In these Python `configs` entries, search is limited to two sites through an allowlist, while fetch has a blocklist naming one host:

```python
configs = [
    {"name": "web_search", "allowed_domains": ["docs.example.com", "arxiv.org"]},
    {"name": "web_fetch", "blocked_domains": ["ads.example.com"]},
]
```